Support for API version 2026-10-21 arrived in the Anthropic C# SDK's Anthropic.Mcp package with release 1.0.0, dated 2026-10-21. The addition was more than a plain feature, because the changelog also flagged it as a breaking change. Someone scanning only the Features list of that release would have found the API version there as the single entry, while the same item appeared among the breaking changes of Anthropic.Mcp 1.0.0.